`/compact` summarizes a Claude Code conversation, and it accepts a focus that tells Claude what to keep:

```
/compact keep the API changes and the test commands
```

The command has a cost of its own. On a long session it is a big request, because it reads the whole conversation in order to summarize it. The cost is higher still once the prompt cache, which discounts re-reading old context while warm, has expired.